**Can a Claude Enterprise admin let a group use a connector but only some of its tools?**

Yes. On Claude Enterprise plans, custom roles cover connectors, and the control works at two levels. For each custom role, an admin first chooses which connectors are available to that role. The admin also chooses which individual tools on those connectors the role's members can use. A role can therefore have a connector available while its members are limited to part of that connector's tool set. Because the choices are made role by role, two custom roles in the same Enterprise organization can be given different connectors, or different tools on the same connector.